A café owner sits across from her licensed agent, likes the number she sees, and takes out a credit card. She asks whether she can pay now and walk out covered. The agent built the quote in Claude and has to explain what that quote does and doesn't mean.

The agent used MGT Quoting, a Claude marketplace plugin for quoting MGT small-business commercial insurance. Through it, Claude can create, edit, and validate quotes, but Claude doesn't bind coverage, meaning put the insurance in force, and it doesn't take payment. The café owner therefore can't pay or get coverage bound through Claude.

A further condition applies even to a quote that has been validated and rated: every quote stays subject to MGT underwriting review. The agent should present the café's quote with that condition attached.